Kwame is a data analyst at a sports federation who has been asked whether he could connect Claude to the league's results service. He mostly writes SQL, but he can follow the Python scripts his colleagues share, and he once fetched weather data with web requests. He wonders whether he knows enough to start learning.

For Claude Academy's course on building an MCP server (academy.claude.com/courses/build-an-mcp-server), he does. An MCP server connects Claude to an API through the Model Context Protocol, an open-source standard. The course has two prerequisites: you should be able to read Python, and you should have called an HTTP API before. Reading his colleagues' scripts meets the first, and his weather-data requests meet the second. A colleague who had never called an HTTP API would be missing one of the two.